Only one fallback ERP rule per Tres Finance integration, correct? And how is it marked?

Correct: the tres-erp-rule-suggestions skill in the TRES Finance plugin for Claude Code states that there is only one default rule per integration. That rule is the catch-all fallback for all account fields. It is marked differently in two places. In the `upsertRule` mutation, which applies a rule through the tres-finance MCP server, the default rule uses `type: "DEFAULT"`. In `rules.json`, the file where the skill writes approved rules before applying them, a default rule is marked with `"is_default": true`.